Ingrid keeps an ask rule for delete commands, so she expects a prompt before Claude Code removes anything. Running in auto mode one afternoon, she sees a recursive delete blocked outright instead of the familiar question, and she wonders whether her rule was ignored.

It wasn't ignored; the order changed in Claude Code 2.1.352. Auto mode has a safety check, and when that check flags a recursive delete, auto mode now blocks it even if an ask rule covers the command. This applies where the user is able to allow a blocked command.

Her rule still takes effect afterward. Once Ingrid allows a retry of the blocked command, the ask rule's prompt opens, and she answers it as before. A flagged recursive delete thus passes two steps: allowing the retry, then the rule's own prompt.